One client of a branch advisor holds most of her money in a single company's stock, and the risk platform refuses to save the portfolio. Trimming that weight slightly would probably get it through.

The `/pre-meeting` skill in Anthropic's Claude for Financial Advisors plugin forbids that fix. Analytics platforms impose constraints such as concentration limits, minimum holdings and identifier formats, and real positions may simply not fit. Claude is told never to drop a position, merge holdings, substitute a proxy the advisor didn't name, or adjust a weight to get past a rejection. It reports the failure in Portfolio Review with whatever reason the platform gave, skips the analytics for this prep, and keeps the portfolio data source's own performance and drift data. The platform's limits are not restated, because the platform enforces and changes them, and a copy can only drift toward being wrong.